**Retrospective: two reports that ended without `satisfied`**

Our team generates weekly reports with outcomes in Claude Managed Agents, a beta feature enabled by the `managed-agents-2026-04-01` header. Each session receives a description and a rubric, and a grader evaluates the deliverable after each iteration. Every evaluation closes with a `span.outcome_evaluation_end` event whose `result` is `satisfied`, `needs_revision`, `max_iterations_reached`, `failed` or `interrupted`. Our handler covered only the first two: `satisfied` puts the session in `idle`, and `needs_revision` starts another iteration cycle. Two runs fell outside that handling.

**Run one ended as `failed`.** The description requested a CSV export, while the attached rubric, copied from another job, demanded a single `.xlsx` file with labeled sheets. `failed` is the result returned when the rubric does not apply to the deliverables, and a description that contradicts its rubric is one such case. The session went to `idle`. We corrected the rubric and defined a new outcome.

**Run two ended as `max_iterations_reached`.** The handler treated the session as idle the moment this event arrived, which was premature. After that result the grader does not run again, but one final acknowledgment turn still takes place before the transition to `idle`.

**What changed.** The handler now branches on all five values and waits for `idle` after `max_iterations_reached`. We also stopped discarding sessions at the end of an outcome. Once the final evaluation is done, a session can continue conversationally or accept a new outcome, and it keeps the prior outcome's history. For run two, an analyst continued in the same session and asked about the unmet criteria.